Marisol runs a small company that installs commercial kitchens. Her salespeople track prospects in one spreadsheet, her marketing assistant keeps a second list, and customer complaints sit in a shared inbox. She wants to know what kind of system would hold all three in one place.

Zoho CRM is one such system. Its listing in the Claude marketplace describes it as a cloud-based sales and customer platform that brings sales, marketing, and customer service together. Teams use it to manage leads, contacts, accounts, and deals. Several named features cover specific jobs: Blueprint lets a team follow structured sales processes, workflows and Cadences automate follow-ups, and Zia supplies AI insights. For Marisol, that would mean prospects tracked as leads and deals, a defined sales process in Blueprint, and automated follow-ups. The same listing offers a connector that links Claude to Zoho CRM.